Feed orders at a public aquarium were supposed to wait for the head keeper. The developer read the purchasing agent, switched the toolset-wide setting, and sent everything back, yet the ordering tool still ran on its own.

The agent runs on Claude Managed Agents, in beta on Amazon Bedrock. A toolset's general permission policy sits in `default_config.permission_policy` (Java, PHP: `defaultConfig.permissionPolicy`; C#, Go: `DefaultConfig.PermissionPolicy`), and per-tool entries sit in `configs` (C#, Go: `Configs`). An entry's policy wins over the toolset's, and an entry that was read and sent back holds on to the policy it had. The ordering tool's entry therefore ignored the new default.

Both levels need this value: the toolset, and every entry that names a different policy.

```json
{"type": "always_ask"}
```

The update replaces the agent's `tools`, so it also has to carry everything else the aquarium wants kept.